# Design note: a test-results chart in a Claude Code mod

**Goal.** Our Claude Code mod shows a chart of recent test runs. The team uses kitty, iTerm2, tmux and the Desktop app.

**Element.** The chart is a PNG, so we use `Image`, which draws a PNG or raw pixels in the terminal and in the Desktop app.

**How we pass the data.** We rejected a path in `source.file`. In iTerm2, tmux and the Desktop app, an `Image` with a file path renders nothing but its `alt` text. Encoding the chart as base64 in `source.png` lets it draw in those places, provided their other requirements hold. Raw pixels would go in `source.rgba`.

**Fallback text.** Some sessions will never see the chart. A session inside GNU screen gets the dimmed `alt` text no matter which terminal hosts it, and so does every background session, regardless of the terminal it's attached from. Unsupported terminals and tmux setups that miss a requirement behave the same way. The `alt` text must therefore work as a complete statement, such as "12 of 14 runs passed; the last two failed."

**Placement.** The chart goes in a pane, which is a sidebar beside the transcript in a wide fullscreen terminal, or a framed region above the prompt otherwise. Other places are open to a mod as well. It can draw in a band or in Claude Code's own rows, such as the spinner. It can ask Claude Code for a toast, status line or log line without starting a turn, or for a question dialog that holds a tool call until the user decides. We announce a finished run with a toast.